After an afternoon of stripping fields from a request, the developer of a conference-agenda planner still gets `400 invalid_request_error` from Claude Fable 5.2. Older Fable models fail the same way. Her company's organization is configured for zero data retention (ZDR).

The request body is not at fault. ZDR organizations receive this error when calling Claude Fable 5, Claude Fable 5.1 or Claude Fable 5.2. Claude Fable 5.1 and Claude Fable 5.2 are Covered Models, which require 30-day data retention. For Claude Fable 5.1, ZDR is possible only if Anthropic expressly authorizes it.

She should stop debugging the payload and take the retention setting to whoever administers the organization. Switching to Claude Opus 5.6 is not an automatic way out: it also requires 30-day retention unless Anthropic has authorized the organization to use it with zero data retention.